Amazon Bedrock supports `eager_input_streaming`, the tool-definition field that streams a tool's input fragments as Claude generates them instead of buffering each parameter first. Older Bedrock deployments are the exception. Deployments of these models have returned a 400 on the field:

- Opus 4.5 and Opus 4.6
- Sonnet 4.0 and Sonnet 4.5
- Haiku 4.5

When one of them does so, delete `eager_input_streaming` from the tool definitions sent to that deployment. The tool then uses the default behavior, in which each input parameter is buffered and validated before it streams.